An accountant picked her favourite Claude model last month, yet each new conversation now opens on a different one. She keeps switching back by hand and finally asks the company's administrator whether something is overriding her choice.

The administrator can check through the Compliance API with GET `/v1/compliance/organizations/{organization_id}/settings`. The `default_model` setting, which reports the organization-wide default model, has two booleans for this. `enforced` says whether the default model applies to new conversations even for members who chose another model before. `effort_level_enforced` says whether the setting's `effort_level` applies to new conversations that use the default model, even if the member previously chose a different level.

An `enforced` value of true could explain what the accountant sees. It does not guarantee identical starts for everyone: even when the default is enforced, the model and effort level that a member starts with can also depend on the product and on other settings.